`--allowedTools` and `--tools` are Claude Code launch flags that take a list, and their behavior changed in version 2.1.333. Some lists given as several values now stop the launch. The fix is to put the whole list in one value, as in this form:

```
--allowedTools "Read,Edit,Write"
```

The change applies to some multi-value lists, and it covers both flags.